**The Claude desktop app is on the same laptop as my MCP server, so I figured I could just add `http://localhost:3000/mcp` as the connector URL. Shouldn't that work?**

It won't, even on the same machine. When you add an MCP server by its URL, whether on claude.ai or in the Claude desktop app, Claude connects to it from Anthropic's infrastructure over the internet. A `localhost` address can't be reached by that route.

Give the server a public HTTPS URL, or expose it through a tunnel while you iterate, and add that URL as a custom connector. Add authentication before hosting it for other people: the quickstart server, as written, lets anyone who can reach it call its tools.